A database table of Security posture results from Claude Platform's Compliance API needs a column that identifies each control. The label "Allowed email domains" is a poor candidate: it comes from `display_name`, English text meant for display, and its wording can change. The value `allowed_invite_domains` names the same control permanently and for every organization, as `oauth_conditional_access` does for its control. Those stable values come from the control's `id` field.